The bucket-to-organization tie in Enterprise Frontier Safeguards (EFS, beta) on Claude Platform on AWS forms once a workspace uses your bucket. From then on the bucket belongs with that Anthropic organization, and you can't delete its storage destination, the connection you set up for the bucket in the Claude Console. Treat this link as permanent, and plan to use the bucket with that one organization only.